If a Claude Managed Agents (beta) memory store can still be read through the API but can't be written to or attached to new sessions, that matches the archived state. Deletes and redaction also remain available in this state. A memory store, the workspace-scoped memory that persists across sessions, can't be brought back out of it, because the API has no unarchive. The operation that puts a store there is ArchiveMemoryStore, sent with the beta header `agent-memory-2026-07-22`:

```http
POST /v1/memory_stores/{memory_store_id}/archive
```